**`@input_guardrail` and `@output_guardrail` in a port to the Claude Agent SDK**

`@input_guardrail`, which validates the user's message in the OpenAI Agents SDK, becomes a plain Python function called before the loop in the Claude Agent SDK. A `UserPromptSubmit` hook is the alternative for this input check. `@output_guardrail`, which validates the agent's final answer, becomes a plain function applied to `ResultMessage.result`. Plain-function guardrails stay in application code: the run function calls them, and they are not registered on a framework object.